# Troubleshooting: a listener is missing in the email-agent demo

**Applies to:** the TypeScript `ListenersManager` class in the email-agent demo of Anthropic's claude-agent-sdk-demos repository. A listener is a script in `agent/custom_scripts/listeners` that handles email events.

**Symptom:** you added a listener file, but it never fires.

**First check.** Ask the manager what it has loaded:

```typescript
await manager.loadAllListeners();
console.log(manager.getAllListeners());
console.log(manager.getListener("package_tracking"));
```

`getAllListeners()` gives back the `ListenerConfig` of each loaded listener. `getListener(id)` gives back the `ListenerModule`, meaning the config and handler together, or `undefined` when nothing with that ID is loaded. If the listener is absent, work through the causes below.

**The file name is filtered out.** `loadAllListeners()` empties the current set, reads the directory, and loads only files that end in `.ts` and do not begin with `_`. A file called `_package-tracking.ts` is passed over, and so is one with a different extension. The method returns an array of the configs it loaded, which you can also inspect.

**An export is missing.** Registration requires the module to export both `config` and `handler`. A file with only one of them is not registered.

**The listener is disabled.** When `config.enabled` is not true, the log shows "Skipped disabled listener" followed by the ID. Such a listener is invisible to both `getAllListeners()` and `getListener(id)`.

**The import failed.** Each file is loaded with a dynamic import that carries a timestamp query string:

```typescript
const module = await import(`${filePath}?t=${Date.now()}`);
```

A try/catch surrounds it, so a broken file produces a logged error while the other files load normally. Search the log for "Error loading listener" and the file name.